**Can a company link to our app before they've even set up billing with Anthropic? I thought approval would be blocked.**

They can. In Linked billing, a beta feature of Claude Platform OAuth, a customer's Claude organization can finish linking before Anthropic is able to bill it, and having no billing set up yet is one example. For that reason, the message your product shows after the code exchange should say that the customer is linked and should not say that billing is active. If you later bill a request to an organization that can't be billed, the Claude API can refuse it with `user_profile_not_billable`. It either bills the customer or refuses the request, and never charges you instead.